An events agency's developer, Pavel, has a dozen client tools in his Claude Messages API requests. One of them, `ad_feed`, returns links that the model has no reason to open, and he doesn't want to list the other eleven by hand.

The web fetch tool (`web_fetch_20250910`) filters link sources through `url_sources`, which has four variants. Under `"all"` a source contributes in full, and under `"none"` it contributes nothing. Under `"only"` just the named tools' results contribute, while under `"except"` every result but the named tools' contributes. The `"only"` and `"except"` variants carry a `tools` array of tool references, each an object with `type: "tool_reference"` and a `name` string. Pavel needs `"except"`:

```json
{
  "type": "web_fetch_20250910",
  "name": "web_fetch",
  "url_sources": {
    "client_tool_results": {
      "type": "except",
      "tools": [{"type": "tool_reference", "name": "ad_feed"}]
    }
  }
}
```